**Q: Can I just tick "Skip issuer metadata validation" in the MCP Inspector whenever OAuth gives me trouble?**

No, it is not a general fix for OAuth problems. The option, found in a server's OAuth Settings in the MCP Inspector web client, is only for an authorization server that meets two conditions: you trust it, and it is known to publish a non-matching issuer.

Microsoft Entra ID's multi-tenant endpoints are an example of that case. If your authorization server isn't one you trust, or you don't know that it publishes a non-matching issuer, leave the option off so that the validation still runs.